**I don't have a plugin, only some skills and agents in my project's `.claude` folder. Can Claude Code still check them without a manifest?**

It can. When the directory you pass to `claude plugin validate` has no `.claude-plugin/marketplace.json` and no `.claude-plugin/plugin.json`, Claude Code validates the component files, and the directory's name decides which ones:

* For a directory named `skills`, `agents`, or `commands`, it checks the files inside it.
* For a directory named `.claude`, it checks the `skills`, `agents`, and `commands` directories inside it.
* For any other directory, it checks those three directories under its `.claude`.

From your project root, this command covers all three component directories:

```bash
claude plugin validate .claude
```

To check only the skills, pass `.claude/skills` as the path.